Since the Zoom Video SDK on Linux needs its own bundled Qt5 rather than a system installation, those libraries must be placed in the SDK's library directory. The Zoom plugin's Qt5 dependencies guide, in Anthropic's knowledge-work-plugins repository, notes that the Qt5 libraries are found in the SDK samples and brings them across with this recursive copy:

```bash
cp -r samples/qt_libs/Qt/lib/* lib/zoom_video_sdk/
```

The files come from `samples/qt_libs/Qt/lib/` and land in `lib/zoom_video_sdk/`.